To detect tool calls that a hook refused in Claude Code, filter its OpenTelemetry events for `decision` of `"reject"` together with `source` of `"hook"`, and read `tool_use_id` on the matches. A broader rule, covering any call that was allowed or denied and the origin of that choice (configuration, a hook, or the user, for example), uses `decision`, `source`, `classifier_verdict`, `permission_mode`, and `tool_name`. It can use `tool_parameters` too if `OTEL_LOG_TOOL_DETAILS=1` is on. Both rules query the same event, `tool_decision`.